# Deciding whether to watch the recording of "What's new in Claude Code"

A recording is available of "What's new in Claude Code", a Code w/ Claude 2026 session. These questions help match it to what a viewer needs.

**How much time does it take?** The session was billed as a twenty-minute summary, so it suits someone who wants a short overview of what was new in Claude Code.

**Is the goal to learn what was released?** One of the three topics that the session covered was what shipped in Claude Code.

**Is the goal to understand the reasoning?** The session also addressed why the new work was built, so it went beyond naming the releases.

**Is the goal to begin using it?** How to get started was the third topic in the session's description.

**What does "new" mean here?** The session belongs to Code w/ Claude 2026, and the recording reflects what was new in Claude Code when the session was given.

A viewer who wants any of those three topics can find the recording through the "Watch recording" option on the session's page on claude.com.